A freelancer juggling a storefront and a billing service keeps describing sessions as "the one in the left terminal" when asking Claude to pass notes between them. He would prefer names he chose.

In Claude Code cross-session messaging, which lets Claude send text between your sessions (v2.1.224 or later on macOS and Linux, including WSL 2; v2.1.234 or later on native Windows), a session answers to the name you give it. He can set one with the `--name` flag or with the `/rename` command:

```text
/rename billing
```

Naming is optional. A session without a chosen name gets one from Claude Code, and for an interactive session that is the name displayed in listings of running sessions.